# Comparison: limits and timeouts in Claude Code 2.1.295

Claude Code 2.1.295 touched several limits. Some have fixed values, and others take a value that the user or administrator chooses.

## Fixed limits

| What is limited | Earlier | In 2.1.295 |
|---|---|---|
| MCP tool descriptions loaded through tool search | Cut at 2,048 characters | Cut at 16,384 characters |
| Claude Tag settings confirmation cards in a Slack channel | Open for 10 minutes | Open for 30 minutes |

MCP is the Model Context Protocol, which links Claude Code to tool servers, and Claude Tag is Claude working in Slack.

Two more fixed limits arrived in the release. A WebSocket (`ws`) MCP message over 16 MiB closes the connection without being parsed, matching the limit that the other transports already had. Subagents preload no more than 32 skills from the `skills` field, and each skill is loaded once. The remaining skills stay reachable for a subagent that has the Skill tool.

## Limits you set

`CLAUDE_CODE_RETRY_WATCHDOG_MAX_WAIT_MS` applies to unattended retry mode, which is `CLAUDE_CODE_RETRY_WATCHDOG`. It caps how long that mode waits out 429 and 529 errors.

`timeouts.upstream_ttfb_ms` applies to the Claude apps gateway, on its Bedrock, Vertex, Foundry and other cloud upstreams, the services to which it sends model requests. It bounds the time a stream may take to start, after which the request fails over or gets a 502. The two settings address different waits: one concerns retries after errors, and the other concerns a stream that has not begun.